**If I turn on cross-matter context in the product-legal plugin, skills will start pulling in all my matters automatically, won't they?**

No. According to the matter-workspace skill in Anthropic's claude-for-legal product-legal plugin, setting the `Cross-matter context:` flag in the practice-level CLAUDE.md to `on` permits a skill to read files across matter folders only when you explicitly ask it to. The skill's example of such a request is "compare our position on liability caps across the last five vendor matters". Even with the flag `on`, the default is to load only the active matter, meaning the one named on the `Active matter:` line, unless you ask for a cross-matter view.